Claude might call the `wait` tool for more output after a job has already ended if the application closed the call with a `completed` result that has no `content`. The Claude Messages API does not reject such a result, so no error points to the problem. The situation arises with async tools when the last piece of output went out in a `tool_result` block with `status: "running"`. The fix is to give the closing block, called the final result, a brief statement such as `Job 12 has finished.` as its `content`.